Which projects a company can justify, and how fast it can react to market opportunities, are both expected to shift when development timelines shrink. Anthropic attaches a condition to this forecast: the shortening, which it calls timeline compression, comes to organizations that integrate agents intelligently into their software development lifecycle. The prediction opens Trend 6 of the company's 2026 Agentic Coding Trends Report.